**tres-data-collection-commit**, a skill in the TRES Finance plugin for Claude Code, lets the user pick wallets conversationally, with replies such as "the three Ethereum ones", "Treasury Hot and Cold Storage" or "IDs 123, 456, 789". It tells Claude to resolve the reply to a list of internal account `id` values and never to call the `triggerCommit` mutation, which starts data collection in Tres Finance, with an unresolved name. If a named wallet cannot be confidently resolved, Claude is to ask the user to clarify instead of guessing.